Room bookings at a co-working space pass through an agent, and the client receives some events twice, once from history and once live. The developer's filter marks every ID as handled on first sight, including approvals that the server hasn't yet acted on.

In the TypeScript reference custom tool loop for Claude Managed Agents, the `track(event)` function that records session events opens with a more careful filter:

```typescript
if (!("id" in event) || seen.has(event.id)) return;
if (event.processed_at) {
  seen.add(event.id);
} else if (event.type === "user.tool_confirmation") {
  return;
}
```

Events without an `id`, and IDs already in the `seen` set, are ignored. An ID enters `seen` only once `processed_at` is set. Unprocessed events of other types are still tracked. The single exception is `user.tool_confirmation`, the allow-or-deny answer to a call, because an unprocessed one is only queued and the server can still drop it.